How a Claude API object gets created in the Anthropic Java SDK depends on the kind of class it is.

| Kind of class | How to create an instance | Builder and `toBuilder()` |
|---|---|---|
| Most request and response classes | A builder, as in `MessageCreateParams.builder()` | Yes |
| Union | A static method, such as `ContentBlockParam.ofText()` | No |
| Enum-like class | A constant, such as `Model.CLAUDE_OPUS_5_6`, or `of()` | No |

For `Model` and other enum-like classes, `of()` is the call to make when no constant exists for the value.